Running your own Python code just before each user message reaches the model is a job for a hook in the Claude Agent SDK, that is, a callback fired automatically by the SDK. The Agent SDK workshop demo uses this moment to read saved memories on every message. You pass a dict to the `hooks` option, with the event name as key and a list of hooks as value. The event for this moment is `UserPromptSubmit`:

```python
hooks = {"UserPromptSubmit": [memory_hook]}
```